**Designing the return value of a custom tool for self-hosted Claude Managed Agents. Is it better to send everything and let the agent pick out what matters?**

Send only what the agent needs. On a self-hosted Claude Managed Agents server, long text in a custom tool result is cut, and there's no warning when that happens. If your tool returns a full database dump or a very long report, the part that the agent needed might be in the text that was dropped, and nothing tells you so. Do the filtering inside the tool: select the relevant records or fields first, then return that smaller result.